Two things puzzle the developer of a music school's practice-planning agent. Notes written to disk don't reach permanent storage on a steady clock, and he wants control over whether removing an outdated file erases it there too.

The notes are in memory stores, which `EnvironmentWorker` syncs with local copies on a self-hosted sandbox in Claude Managed Agents (beta). Two of its options apply.

`memory_sync_interval` (TypeScript: `memorySyncIntervalMs`; Go: `MemorySyncInterval`) is the minimum gap between two syncs while the session runs, 15 seconds by default. No timer drives it. The worker checks the interval after each call to a tool that runs in your sandbox, which explains the uneven timing he observed.

`memory_sync_deletions` (TypeScript: `memorySyncDeletions`; Go: `MemorySyncDeletions`) decides whether a file the agent deletes locally is deleted from the store as well. That is the option he sets for the outdated files.